The response field named `context_management` tells a developer what context editing did to a Claude API request. Context editing is a beta feature (header `context-management-2025-06-27`) that clears old content before the prompt reaches Claude. Inside the field, `applied_edits` holds one object for each edit that was applied. Every object names its strategy in `type` and adds statistics on the content and the input tokens that were cleared.

```json
{
  "context_management": {
    "applied_edits": [
      {
        "type": "clear_tool_uses_20250919",
        "cleared_tool_uses": 8,
        "cleared_input_tokens": 50000
      }
    ]
  }
}
```